The kitchen assistant at a restaurant group runs all day on Claude Fable 5.2. Its developer noticed that the Claude API summarizes old history once the chat passes a size limit, and decided that this moment was safe for swapping tonight's specials into the system prompt and adding a supplier-ordering tool. Reasoning now gets rejected right after those swaps.

The summary is a threshold compaction block, and it resets less than the developer assumed. Under preserved thinking, each `thinking` block on Claude Fable 5.2 is checked against three things: the top-level `system` prompt, the `tools`, and the preceding `messages`. After a threshold compaction block, only the check on `messages` restarts. `system` and `tools` stay checked across the compaction.

Both therefore have to go out unchanged before and after the summary. Tonight's specials belong in a newly appended message that remains in the history.